**Q: We auto-merge Renovate updates on purpose. Can PR Steward start on those without someone commenting each time?**

Yes. Add `allow_auto_merge: true` under `steward:` in `.claude/skills/steward/SKILL.md` on the default branch:

```yaml
steward:
  bot_authors: ["bot:renovate"]
  allow_auto_merge: true
```

Claude Code's PR Steward can then start by itself on a listed bot's pull requests that have GitHub's auto-merge on, which it otherwise skips. If PR Steward skipped a pull request before you added the key, have the bot push to that pull request again.

The key carries a risk: a fix from PR Steward can merge before any person reads it. Your branch rules decide whether a review is needed first, so require an approval, and a new one after a push, if you want someone to see each fix.